A biology tutor is preparing a lesson on food webs. She needs a new shared board with a part for each habitat, a card for each species, the instructions held in place, and lines showing who eats whom.

The Padlet connector for Claude supports each step. It lets users create padlets, which are Padlet's collaborative boards, and organize them with sections, layouts, wallpapers, and appearance settings. A section per habitat handles the grouping. Posts can be added, edited, arranged, pinned, and sorted, so the species become posts and the instructions become a pinned one.

The lines depend on the format she picks. The connector draws connections between posts on Freeform boards, so a Freeform board is the one to choose for the predator and prey links. The related tools include `create_padlet`, `create_posts`, and `create_post_connection`.